Each new retail brand that signs up with a product-description agency gets its Claude Platform setup from an onboarding program the agency wrote. One step is missing from that program: connecting the agency's own cloud key so that Claude's stored data is encrypted with it. The developer wants that step done in code.

The feature is customer-managed encryption keys (CMEK), where a key created in the customer's AWS KMS, Google Cloud KMS, or Azure Key Vault is used by Anthropic to encrypt certain data at rest. On Claude Platform, the Admin API can both add an encryption key and attach it, which suits an automated flow. Setup requires the Organization Admin role. The attach call deserves a safeguard in the program, because an attached key cannot be removed or replaced, and a workspace with a key must retain data.